Writing a function is not enough for Claude to use it as a tool. Claude has to be told what arguments the function requires, and it needs help understanding when and how to call it. When building tools for Claude on Amazon Bedrock, you supply this description for each tool function in the form of a JSON Schema.